**Zoom Whiteboard MCP: user OAuth is the method that was actually shown to work for reading boards, right?**

Right. According to the Whiteboard MCP reference in the Zoom plugin, a partner-built Claude plugin in the anthropics/knowledge-work-plugins repository, user OAuth with Whiteboard scopes was the verified working path for two tools: `list_whiteboards` and `get_a_whiteboard`. The verification is stated for those two tools, and it depends on the token carrying Whiteboard scopes. Server-to-Server OAuth does not have the same status, because the plugin's reference says that execution of the Whiteboard read tools over that method must be validated separately for your app.